The header value `managed-agents-2026-04-01` identifies the Claude Managed Agents beta. Four platforms support the feature, and its status is beta on all of them:

- Claude API
- Amazon Bedrock
- Claude Platform on AWS
- Claude Models on Google Cloud (Anthropic managed)

Amazon Bedrock and Claude Platform on AWS are listed as separate platforms.